The `respond_by` value in a Safety Notice states when Anthropic asks for an answer, and it can be `null`. A Safety Notice is Anthropic's message about your Safety Cases or organization in Enterprise Frontier Safeguards (beta). The value has no effect on a Safety Case's response window, which remains 7 calendar days from the case's `created_at`. For a case created at `2026-11-23T18:42:07Z`, a notice might carry this field:

```json
"respond_by": "2026-11-30T18:42:07Z"
```